**Lifetime of a per-message effort level**

A per-message effort level (Claude API, beta) is set by a `system` message with `output_config.effort`, and it has a defined start and end. The start is a `user` turn that brings new input. The end comes only when a later message changes the level, so it carries across any number of turns until then. One kind of `user` turn can't serve as the start: a turn made up of nothing but `tool_result` blocks isn't treated as new input.